A freelance developer named Marcus was drafting a proposal to build a scheduling assistant on the Anthropic API. Before quoting the job, he wanted to know what Anthropic offers regarding HIPAA, so that he could describe it accurately if the topic came up on a call.

Anthropic lists a HIPAA-ready configuration among its compliance credentials for commercial products such as Claude for Work and the Anthropic API, and a BAA is available. The precise wording for his notes is "HIPAA-ready configuration (BAA available)."

Scope matters when he repeats it. The statement concerns the commercial products. Marcus's personal Claude Pro account belongs to the consumer products, alongside Claude Free and Max, and those are covered separately. Anthropic's Trust Portal has more information and takes requests for copies of compliance documentation.